**Fields of a dream's `usage` object (Claude Dreams API, beta)**

The `usage` object on a dream has four fields: `input_tokens`, `output_tokens`, `cache_creation_input_tokens`, and `cache_read_input_tokens`. Each one is a number in int32 format. Together they report the token counts of the dream, which is the Claude API's asynchronous job for writing a reorganized version of a memory store from past sessions. The Dreams API is in beta, and its response shapes may change during the research preview.

```json
"usage": {
  "cache_creation_input_tokens": 0,
  "cache_read_input_tokens": 0,
  "input_tokens": 0,
  "output_tokens": 0
}
```